**Inside the schema or beside it? Placing the cache marker on a tool**

Beside it. To cache tool definitions on the Claude Messages API, the marker goes directly on the tool object, as a sibling of the schema, the name and the description. With `get_weather` listed first and left unmarked, the second and last tool looks like this:

```json
{
  "name": "get_time",
  "description": "Get the current time in a given time zone",
  "input_schema": {
    "type": "object",
    "properties": { "timezone": { "type": "string" } },
    "required": ["timezone"]
  },
  "cache_control": { "type": "ephemeral" }
}
```

Both tools end up in the prompt cache, since everything up to and including the marked tool forms one prefix. The key that does this is `cache_control`.